**Q: Which request headers does Claude's `GET /v1/models/{model_id}` take?**

Two headers are listed for the Get a Model endpoint of the Claude Models API: `anthropic-version` and `anthropic-workspace-id`. Both are strings, and both are marked optional. A typical request to the Claude API sends the version header along with the credential:

```bash
curl https://api.anthropic.com/v1/models/$MODEL_ID \
    -H 'anthropic-version: 2026-10-21' \
    -H "Authorization: Bearer $ANTHROPIC_API_KEY"
```

The `anthropic-workspace-id` header shows up in the example request for Claude Platform on AWS, which sends it as `-H "anthropic-workspace-id: $ANTHROPIC_AWS_WORKSPACE_ID"` next to `anthropic-version`.